**My playbook file for the commercial-legal plugin has no `confirm_routing` line. I take it Claude is still supposed to check with me before reviewing?**

Correct. The `/commercial-legal:review` skill in Anthropic's claude-for-legal repository treats a missing `confirm_routing` field as `true`, which is also the default. The setting controls whether Claude confirms its choice of review skill with you before proceeding. It belongs under `## Review preferences` in `~/.claude/plugins/config/claude-for-legal/commercial-legal/CLAUDE.md`:

```markdown
## Review preferences

confirm_routing: true   # Set to false to skip routing confirmation and proceed automatically
```

The plugin's cold-start interview should ask about this preference. As trust builds, you can set it to `false`.